`assist` is one of three `pedagogy_posture` values that a supervisor's guide can set for the `memo` skill in Anthropic's legal-clinic plugin (anthropics/claude-for-legal). In this posture Claude produces the memo scaffold and the framework rule statement, and flags items for student review. The student edits and learns by reviewing. The posture has a fixed limit: the `[STUDENT ANALYSIS]` and `[STUDENT CONCLUSION]` blocks are always left blank by design, so the application and the conclusion are not produced.